**Picking a backend for model calls on self-hosted Claude Managed Agents. It's just plumbing, right? Agents act the same whichever one I choose?**

Not entirely. The server can send model calls to three kinds of inference provider: the Claude API, a cloud provider, or a model gateway that you operate. Two behaviors follow from that choice.

First, an image or document with a `url` source in a user message loads only when the server calls the Claude API with no model gateway. In other setups, the model gets just the URL, so use `base64`, or `text` for a document.

Second, with a model gateway or with Amazon Bedrock in AWS GovCloud, create sessions without async tools.

Features such as web tools and fast mode also depend on the inference provider.